**Two naming rules for beta batch classes in the Claude Java SDK**

Message Batches, which run Claude Messages API requests asynchronously, have two entry points in Java. The standard one is `client.messages().batches()`. When a batch relies on a feature that is still in beta, the entry point becomes `client.beta().messages().batches()`. Each entry point has its own family of classes, and the two families are told apart by different rules depending on whether a class describes what is sent or what comes back.

Params classes describe what is sent. Their simple names do not change. A beta batch is still built with `BatchCreateParams`, and `BatchResultsParams` is likewise spelled the same on both sides. Only the package differs, so the import line is what decides which class a file uses, and it has to agree with the client path being called.

Result classes describe what comes back. These are renamed with a `Beta` prefix, which makes them visible at the point of use.

| Role | Standard path | Beta path |
|---|---|---|
| Client | `client.messages().batches()` | `client.beta().messages().batches()` |
| Params package | `com.anthropic.models.messages.batches` | `com.anthropic.models.beta.messages.batches` |
| Creation params | `BatchCreateParams` | `BatchCreateParams` |
| The batch | `MessageBatch` | `BetaMessageBatch` |
| One request's result | `MessageBatchIndividualResponse` | `BetaMessageBatchIndividualResponse` |

The asymmetry has a practical effect on reading code. A variable declared as `BetaMessageBatch` shows at once that the beta path is in use. A call to `BatchCreateParams.builder()` shows nothing by itself, and the reader has to look at the imports. A developer who generalizes the prefix rule to params classes will go looking for a prefixed creation class, when the unprefixed `BatchCreateParams` from the beta package is the one to use.